**Claude in Chrome: plans, surfaces and the side panel**

Claude in Chrome is Anthropic's browser extension for letting Claude see and interact with webpages in Chrome. It is offered on the paid plans: Pro, Max, Ultra, Team, and Enterprise. A subscriber can use it in three places: the Chrome side panel, Claude Cowork, and Claude Code.

People who remember an earlier version of the side panel may find that it looks different. On Pro, Max, Ultra, and Team plans, the side panel now runs as a Claude Cowork session, which gives it the interface that Cowork has on the web and on desktop. A conversation held in this Cowork side panel is saved to the user's history, and it can be reopened on the user's other devices.

Enterprise plans add a condition. The Cowork side panel appears only after an owner or admin has enabled two things for the organization: Claude in Chrome and Cowork in the cloud. Both are required. Until they are on, the side panel uses the classic experience, and an Enterprise user who expected the Cowork version and doesn't see it should contact their admin. Once an admin has enabled it, the Enterprise side panel runs as a Cowork session like the one on the other paid plans.

The Cowork side panel also has its own default for approvals. It starts in a mode called "Automatically approve." In that mode Claude works continuously and pauses only when an action needs the user's approval.